**A plugin in a subdirectory: which submodules Claude Code fetches**

A plugin in a subdirectory of a Claude Code marketplace repository leads Claude Code v2.1.295 or later to fetch two kinds of git submodules when someone adds the marketplace: those inside the plugin's directory, and a submodule that contains the plugin's directory. Put any submodule that the plugin needs inside that directory, and keep a submodule it doesn't need outside.